# One retired policy value, three outcomes in Claude Desktop

A plugin-delivered tool turns `blocked`, a managed MCP (Model Context Protocol) server entry becomes invalid, and a built-in tool falls to `ask`: these are the outcomes in Claude Desktop when a retired policy value remains after October 7, 2026, 12:00 PM Pacific Time. The matching settings are `orgPluginSettings[].tools[].permission`, `managedMcpServers[].toolPolicy` and `builtinToolPolicy`. Writing `ask` in each place avoids the unrecognized value. The one to replace, deprecated in v1.40609.0 (2026-08-27), is `ask-session`.